Before lunch, Kenji's calls to Anthropic's Admin API went through. After lunch, the same terminal returns a 401 error when he retrieves his storage settings. He builds a quoting assistant for landscaping businesses and is midway through storage setup for Enterprise Frontier Safeguards (EFS) on Google Cloud, the beta (Preview) feature that keeps retained Claude prompts and responses in a platform's own bucket.

The admin access token that he exported from the `ant` CLI is short-lived, and the remedy for a 401 is to fetch a new one. He repeats the export:

```bash
export ANTHROPIC_AUTH_TOKEN=$(ant auth print-credentials \
  --profile admin --access-token)
```

Then he retries the call that failed. Switching to a Console Admin API key isn't a way around the expiry for this stage of setup, because such a key can't save EFS buckets or keys.